A sales assistant has Claude draft a quote, then downloads the file, opens her mail, attaches it by hand, and uploads a second copy to the team's cloud folder.

Her administrator can shorten this with `mcpFileUploadsEnabled`. Claude Desktop v20.10192.0 (2026-12-29) changed that setting in third-party (3P) deployments: where it was `true`, Claude could also attach files to Gmail messages and save files to Google Drive. With it on, she can ask Claude to attach the quote to a Gmail message and save a copy in Google Drive. Organizations on Microsoft storage had an extra condition. Claude could save to OneDrive and SharePoint if the organization hosted the Microsoft 365 connector itself, so the administrator should check who hosts the connector before promising that route.